**Q: I've installed loads of skills in Claude Code, and the rarely used ones hardly ever trigger by themselves now. Are they being unloaded?**

They're still available, but their descriptions may have been dropped. On every turn, Claude sees a listing of your skills along with their descriptions, and Claude Code limits that listing to a share of the context window.

Once the listing goes over the cap, Claude Code retains the name of every skill and removes the descriptions of the least-used ones. Claude can still invoke those skills, yet it is less likely to pick one on its own. The cap comes from the `skillListingBudgetFraction` setting, which defaults to `0.01`. A higher value keeps more descriptions visible and costs more context each turn. Run `/doctor` to see how much context the listing takes.